On his first week at a logistics startup, Daniel is asked to explain a legacy script that talks to Claude and is pinned to TypeScript Agent SDK 0.2.x. He expects a large interface to learn, yet the script seems to call only a handful of methods.

The script uses the V2 session API, whose surface came down to three steps:

1. `createSession()` starts a conversation and `resumeSession()` continues one. In code these are imported as `unstable_v2_createSession` and `unstable_v2_resumeSession`.
2. `session.send()` sends a message.
3. `session.stream()` gets the response.

Daniel should add a caution to his explanation. V2 was experimental and is no longer supported, and TypeScript Agent SDK 0.3.142 removed it. An upgrade to that version means rewriting the script with the `query()` API and its session options.